`Anthropic.GoogleCloud` is the C# package that provides the beta SDK client for Claude Models on Google Cloud (Anthropic managed):

```bash
dotnet add package Anthropic.GoogleCloud
```

The Go counterpart is the `googlecloud` package:

```bash
go get github.com/anthropics/anthropic-sdk-go/v2/googlecloud
```

Java takes two dependencies, `anthropic-java` and `anthropic-java-google-cloud`, through either Gradle or Maven. In Gradle they look like this:

```kotlin
implementation("com.anthropic:anthropic-java:3.27.0")
implementation("com.anthropic:anthropic-java-google-cloud:3.27.0")
```